An on-call platform engineer at a ticketing company is tired of copying log text out of Apache Airflow and pasting it into a conversation with Claude. He would like Claude to have a connection to the Airflow system itself.

The Astronomer Data Agents plugin, listed in the Claude plugin marketplace, includes a component for this: an Airflow MCP server. MCP stands for Model Context Protocol, and an MCP server connects Claude to an outside system. The plugin's listing says this server provides full REST API integration in four areas: DAG management, triggering, task logs, and system health monitoring. A DAG is the definition of an Airflow pipeline.

Task logs are one of those four areas, so the text he has been copying by hand falls within the integration. The server comes as part of the plugin, alongside the 22+ skills that the listing describes.